ClaudeBot, Claude-User, and Claude-SearchBot are among Anthropic's robots, a group made up of crawlers and fetchers. These robots are a different thing from agentic browser use, in which a Claude product such as Claude Duet uses an Anthropic-hosted browser to complete a task that a user has directed. A website owner should not treat the three robot names as labels for that hosted browser traffic.